At a real-estate listings site, the cloud administrator wrote an IAM policy allowing `List*` and `Create*` wildcards on the team's workspace ARNs. She assumed that covered asking for more throughput, yet the lead developer still can't see the **Request higher limits** button in the Claude Console.

The resource scope is the problem. On Claude Platform on AWS, `aws-external-anthropic:ListAccountRateLimitIncreaseRequests` (seeing the button) and `aws-external-anthropic:CreateAccountRateLimitIncreaseRequest` (sending the request) are account-scoped. Each must be allowed by a statement with `"Resource": "*"`. A statement written for workspace ARNs grants neither, wildcards or not.

She can add such a statement or attach the `AnthropicFullAccess` managed policy, which grants both actions. For any different policy, including the other AWS managed policies, she reads the policy document and confirms that a `"Resource": "*"` statement allows each action.